To capture the algorithmic essence of a generative art movement, Claude is asked to say how its philosophy appears in noise functions and randomness patterns, in particle behaviors and field dynamics, in temporal evolution and system states, in parametric variation and emergent complexity, and in computational processes and mathematical relationships. Seeded variation, computational beauty, emergent behavior and algorithmic expression must all be emphasized in the text. Anthropic's algorithmic-art skill, in the anthropics/skills repository, sets these requirements.